# Decision guide: Scribe fast mode, Scribe batch mode or `rtms`

The partner-built Zoom plugin for Claude includes a `scribe` skill for Zoom AI Services Scribe and an `rtms` skill for real-time media. The `scribe` skill's guidance can be applied as a series of questions.

**Is the media a file or a live feed?** Uploaded or stored media that needs to become text is routed to `scribe` first. Live meeting media with no file-based upload or batch job is routed to `rtms`. Scribe has no documented real-time streaming API surface, so actual live stream ingestion, low-latency continuous media and server-push media transport all go to `rtms`.

**How many files are there?** One short file suits fast mode, which is synchronous. Stored archives and large sets suit batch mode, which is asynchronous.

**Is the file large or hard to predict?** In that case the skill favors batch mode, even when the file would fit under fast mode's formal size limit.

**Will a hosted UI wait for the result?** The skill recommends an async request/polling wrapper around fast mode instead of keeping the browser open until the full upstream response returns.

**Could short microphone uploads imitate a stream?** This pattern, called pseudo-streaming, is possible, but the skill treats it as a fallback for demos. It warns of repeated upload overhead, drift at chunk boundaries, variability in browser codecs and containers, and the complexity of stitching transcripts together.

**Is other reference material needed?** Claude is told to chain the `rest-api` skill when the user wants the Zoom REST API inventory for AI Services paths. The `webhooks` skill can optionally be chained for webhook signature patterns or generic HMAC receiver hardening.